**Editing a Claude Tag workspace's stored settings**

A caller who needs to change only some settings of a Slack workspace in Claude Tag sends just those settings, and everything omitted keeps its current value. Returning a setting to its inherited value is done by sending null, which clears what the workspace had stored. One refused value blocks the entire request, leaving none of its settings saved. Anthropic's beta API calls this partial update Update Slack Workspace, `POST /v1/organizations/claude_tag/slack_workspaces/{id}`.